`ClaudeServerToolActivity` represents one server tool call, that is, a use of web search, web fetch or code execution on Anthropic's infrastructure. The type comes from Claude for Foundation Models, the beta Swift package for Apple's OS 27 betas. Its `content` describes the call; for a web search that includes the `query` and, once they arrive, the search results. The full list for a conversation is available as `session.transcript.claudeServerToolActivities`.